**Now that Enterprise Frontier Safeguards exists, I've been treating every mention of ZDR in Anthropic's Claude Platform docs as the new version. Is that safe?**

That reading is backwards. Enterprise Frontier Safeguards zero data retention (EFS ZDR) is still a beta and is rolling out. During that rollout, a bare "ZDR" anywhere in Anthropic's documentation outside the Enterprise Frontier Safeguards guide stands for legacy zero data retention (Legacy ZDR).

So when a Claude API feature page says something about "ZDR" with no qualifier, take it as a statement about Legacy ZDR and don't carry it over to EFS ZDR. To see which API features EFS ZDR covers, use the feature eligibility table, which lists coverage for each arrangement.